**Worked Example: Tagging a Project with the Claude Beta API**

An administrator wants to give a project a new tag value. In the Claude beta API, an organization has tag keys, each tag key has a list of values, and each project has its own tags.

First, the administrator looks up the available keys:

```
GET /v1/organizations/apps/project_tag_keys
GET /v1/organizations/apps/project_tag_keys/{project_tag_key_id}
```

The first call lists the organization's tag keys, newest first. The second retrieves a single key, and it works whether that key is archived or not.

Next comes the key's value list:

```
GET  /v1/organizations/apps/project_tag_keys/{project_tag_key_id}/values
POST /v1/organizations/apps/project_tag_keys/{project_tag_key_id}/values
```

Values are listed in order of their lower-case form. The administrator posts the new value. If that value was already on the list, it comes back unchanged, and if it had been archived, it remains archived. For that reason the administrator checks `archived_at` in the response before relying on the value.

Finally, the administrator turns to the project itself:

```
GET  /v1/organizations/apps/projects/{claude_project_id}/tags
POST /v1/organizations/apps/projects/{claude_project_id}/tags
```

The `GET` shows the tags the project has now. The `POST` sets or removes tags by merging the changes into the existing ones. Because values for keys left out of the request are kept, the administrator names only the key being changed, and the project's other tags stay as they were.